A freelance developer has installed Anthropic's Engineering plugin because a client asked which parts of an old web shop need cleaning up. He scans the plugin's slash commands, such as `/review` and `/debug`, and wonders what to type to get a ranked cleanup list.

The answer is the plugin's `tech-debt` skill, from the GitHub repository anthropics/knowledge-work-plugins, and ordinary wording triggers it. Its description lists four trigger phrases: "tech debt", "technical debt audit", "what should we refactor" and "code health". It also applies when the user asks about code quality, refactoring priorities or a maintenance backlog.

So the developer can write "what should we refactor in this shop?" or ask Claude to help sort the client's maintenance backlog. Either request matches the skill's description, and the skill's job is to identify, categorize and prioritize technical debt.